**Changing how often Claude asks before acting**

A user working in Claude Code's terminal interface may want to change which actions Claude carries out on its own and which ones it asks about first. That boundary can be moved in the middle of a session with the keyboard shortcut `Shift+Tab`, which is available at any moment and applies to the current session. The setting that the shortcut cycles is called the permission mode.